**Q: I assume lawyers trust Westlaw's answers mainly because the underlying model is so strong. Is that Thomson Reuters' view too?**

No. In Anthropic's July 8, 2026 article, Thomson Reuters CTO Joel Hron said the model on its own is not the reason a lawyer can rely on an answer from Westlaw, the company's legal research tool. He credited three other things: decades of curated case law, the 2,700+ domain experts across the globe who annotate and enhance that content every day, and the evaluations Thomson Reuters builds on top of models like Claude. Responsibility also stays with a person. In Hron's words, "That human professional is still the one who is accountable for the end work product."